**`#141413` in the Claude button design**

`#141413` belongs to both palettes of the Claude button, the sign-in and Linked billing control in Claude Platform OAuth (beta), but it paints a different part in each.

```css
.claude-button      { --claude-button-text: #141413; }
.claude-button-dark { --claude-button-fill: #141413; }
```

On the light button it colors the words, which sit on a `#FFFFFF` background. On the dark button it is the background itself, behind `#FAF9F5` words. The excerpt shows just the two lines that hold the value.